**Q: Claude Code reports that a plugin "has conflicting version requirements". Can I pick some version that makes everybody happy?**

With the current ranges, no such version exists, and that's what the error says. `<Plugin or Dependency> "<name>" has conflicting version requirements` appears when no version satisfies every range that pins the named plugin or dependency. Claude Code lists the ranges in the message, so you can see which constraints clash.

One of the constraints has to change or go away. You can uninstall one of the conflicting plugins, update one of them, or ask the upstream author to widen the constraint their plugin declares.